**Automating MCP tunnel setup on Claude Platform. I was going to reuse the Admin API key from my workspace scripts. Will that do?**

It won't, because MCP tunnels aren't managed with an API key. Your automation needs an access token with `workspace:manage_tunnels`, and you obtain that token through Workload Identity Federation.

Plan for the cap while you're designing this. Every tunnel is created in a workspace, yet the limit of 10 active tunnels applies to the organization as a whole. If one workspace holds seven active tunnels, all the other workspaces have three left between them. The Claude Console's **MCP tunnels** list shows only the current workspace, so it may display fewer tunnels than count toward the limit.